The Claude Code iMessage plugin uses two local mechanisms on macOS. For reading, it opens the Messages database at `~/Library/Messages/chat.db` directly and uses it for history, search and detection of new messages. For sending, it drives Messages.app through AppleScript. History and search run as direct SQLite queries against `chat.db`, and they cover the full history rather than only the messages that arrived after the plugin's server started.